An engineering lead at a furniture retailer wants to see what it looks like when a helper agent is turned into a plain tool call before her team spends money trying it. The GitHub repository anthropics/single-agent-loop-kit keeps a recorded case. Its support-desk example has a second real run, stored beside the first in `examples/support-desk/example-run/as-tool/`. That run covers a fresh baseline, meaning the system as it started, and a variant in which the `diagnostics` subagent is called as a tool.

The README attaches a condition: read the run after doing your own audit, not before. The plan stored in the folder gives away the verdicts on the subagents. She should therefore audit the example first and open the `as-tool` folder afterwards.